**Q:** To view the version history of a Claude Managed Agents agent on Claude Platform on AWS, do I need something like `ListAgentVersions`?

**A:** `GetAgent` is what you need. That IAM action covers both `GET /v1/agents/{id}` and `GET /v1/agents/{id}/versions`, so a principal who can read an agent can also read its versions. `ListAgents` is for the collection route, `GET /v1/agents`. The write routes have one action each in the `aws-external-anthropic` namespace: `CreateAgent` for `POST /v1/agents`, `UpdateAgent` for `POST /v1/agents/{id}`, and `ArchiveAgent` for `POST /v1/agents/{id}/archive`. Requests sent with the `anthropic-beta` header use these same actions. CloudTrail classifies every one of them as a Data event, a high-volume, data-plane operation.